A good deal of latency work on a Claude API application costs no API money. Studying the source code, going through logs, building a profile of the wait, setting out options and writing candidate diffs all happen without billed calls. Spending begins once a change is timed against the live API. `/claude-api latency-optimize` draws its approval line at that point, so the unbilled analysis comes first and measurement waits for a yes or for a budget the user named.